**Q: We're on a 0.x release of Anthropic.GoogleCloud. I figure 1.0.0 is just the "now it's stable" version bump, so I can upgrade without looking. Right?**

Look before you upgrade. Version 1.0.0 of Anthropic.GoogleCloud, the Google Cloud package of the Anthropic C# SDK (repository anthropics/anthropic-sdk-csharp), came out on 2026-10-21 and added support for the new API version 2026-10-21. The release notes listed that addition twice: once as a feature and once under breaking changes. The 1.0.0 notes listed nothing else and did not spell out which code the break affects, so test your C# application against 1.0.0 before shipping it. The release date and the API version are the same string, 2026-10-21, which makes the pairing easy to remember.